`Client::from_env()?` creates the API client in a Claude Rust SDK program that uses structured outputs. `Client` is imported from `anthropic`, while `MessageCreateParams`, `MessageParam`, and `Model` live in `anthropic::types::messages`. `MessageParam::user(prompt)` builds the user turn, and the code runs inside an async `main` under `#[tokio::main]` that returns `anthropic::Result<()>`.

```rust
use anthropic::{
    Client,
    types::messages::{MessageCreateParams, MessageParam, Model},
};
use schemars::JsonSchema;
use serde::Deserialize;

#[derive(Debug, Deserialize, JsonSchema)]
struct Order {
    item: String,
    gift_wrap: bool,
}

#[tokio::main]
async fn main() -> anthropic::Result<()> {
    let client = Client::from_env()?;
    let prompt = "Extract the order: one desk lamp, gift wrapped.";
    let params = MessageCreateParams::builder()
        .model(Model::ClaudeOpus5_6)
        .max_tokens(1024)
        .messages([MessageParam::user(prompt)])
        .build();
    let response = client.messages().parse::<Order>(params).await?;
    println!("{:?}", response.parsed_output?);
    Ok(())
}
```